# Decision guide: diagnosing a Zoom OAuth token problem

Four symptoms are covered in the OAuth token lifecycle guide of the partner-built Zoom plugin, which lives in Anthropic's knowledge-work-plugins GitHub repository. Match what you observe to one of the questions below.

**Does a brand-new token report "Token expired"?** The guide attributes this to an incorrect server clock. Sync the server's time:

```bash
sudo ntpdate -s time.nist.gov
```

**Does a refresh fail with "Invalid refresh token" (4735)?** A refresh token is the credential an app uses to get new access tokens, and Zoom replaces it with a new one on every refresh, a behavior called rotation. The stated cause of this failure is sending an old refresh token after it was rotated. Inspect the database to see whether the new refresh token is being saved, then inspect the code to see whether it updates both `access_token` and `refresh_token`.

**Does the code exchange fail with "Invalid grant" (4733)?** The authorization code, a temporary value traded for an access token, either sat for 5 minutes or was already used. Exchange it immediately inside the callback. Because each code works only once, it should not be cached.

**Have all of a user's tokens been revoked without warning?** According to the guide, the user either re-authorized the app or removed it. The app should detect 401 and 4741 errors and prompt that user to authorize again.

The first symptom is fixed on the server, the second and third in application code and storage, and the fourth requires action from the user.